A plain string such as "Summarize the repo README" is wrapped twice before the Java SDK sends it to a Claude Managed Agents session. The inner layer is a user message event, which holds the words. The outer layer is the request object, which holds the event. In the beta classes, the words go in through `addTextContent` on the `BetaManagedAgentsUserMessageEventParams` builder, and the finished event goes in through `addEvent` on the `EventSendParams` builder.

```java
EventSendParams.builder()
    .addEvent(BetaManagedAgentsUserMessageEventParams.builder()
        .addTextContent("Summarize the repo README")
        .build())
    .build();
```